**.docx and .xlsx: outside the `document` block's range**

.docx (Word) and .xlsx (Excel) files are examples of formats that the `document` content block of the Claude Messages API does not support. The workaround is to convert them to plain text and place that content directly in the message. One case calls for a different conversion: a .docx file that contains images. Turning it into a PDF first makes use of the built-in image parsing in Claude's PDF support and allows citations from the resulting PDF.